`usage.server_tool_use.web_search_requests` reports how many web searches were made in a streamed Claude Messages API response. The field appears in the `message_delta` event near the end of the stream, next to `input_tokens`, `cache_creation_input_tokens`, `cache_read_input_tokens` and `output_tokens`. In this `usage` object from a `claude-opus-5-6` stream, the count is 1:

```json
{"input_tokens":10682,"cache_creation_input_tokens":0,"cache_read_input_tokens":0,"output_tokens":510,"server_tool_use":{"web_search_requests":1}}
```